`agentpolicy resume` lifts a stop in openshell-policy, the NVIDIA OpenShell reference for Claude Managed Agents in anthropics/claude-quickstarts, when it is run with the same scope as the stop. Resuming does not restore the old sandbox state: a sandbox left without the base rules is replaced rather than reused, so the session's own grants and its `/workspace` are gone. While a stop is in force, the dispatcher checks for it a second time just before the worker starts, which means a stop recorded during sandbox creation still keeps that worker from running.